**Why Claude Code can miss profile or federation credentials set in managed `env` blocks**

On a direct connection to `api.anthropic.com`, the check for Anthropic profiles and federation credentials runs before Claude Code applies any server-managed or endpoint-managed `env` block. A value an administrator delivers through either kind of managed policy may therefore go unseen. For sessions that support these credentials, the values belong in the launching environment, meaning the shell or service that starts Claude Code. That applies to the Workload Identity Federation variables, `ANTHROPIC_CONFIG_DIR` and `ANTHROPIC_PROFILE`, which should be left out of both managed blocks.